The served version of a member-owned plugin is the version the member actually has, and it can differ from the newest one. A change that began reaching organizations gradually on January 7, 2027 allowed a Git-synced update to wait for its content scan while the member keeps their current version. Plugins API code that treats the newest version as the served version rests on an assumption that no longer holds and should be updated.